If Anthropic refuses the root that you supply as the certificate authority (CA) of a Claude Enterprise MCP tunnel, check whether that root is publicly trusted. Tunnels require a private, self-signed root, so a publicly trusted one is turned away. This differs from an intermediate CA, which is also the wrong type but uploads without an error.